Claude Code settings downloads appear in two places in the Enterprise Admin Console while **Report desktop usage to this organization** is on. The Claude Code page counts the members who have downloaded the settings since the last saved change, and a change to any group's policy counts as such a change. The Team table on the Desktop usage page lists the Claude Code version and time of each member's last download in the period chosen on that page. A download shows only that Claude Code received the settings, and doesn't confirm that hooks run.